# Runbook: a Claude Managed Agents workflow run started that nobody approved

**Scope.** This runbook applies to Claude Managed Agents sessions that use dynamic workflows (beta, header `managed-agents-2026-04-01`). A workflow is a program the agent writes to run many agents, and a workflow run is one execution of that program on the server.

**Why it happens.** The platform has no approval gate in front of a run. The turn in which the agent writes a workflow is the same turn in which it starts the run.

**Steps**

1. Open the session's event stream, which is where a client follows runs.
2. Find the `workflow_run.created` event. It appears as the run starts and gives the run's name, description and phases (the named stages of the work).
3. Confirm that you have the right run. Several runs can be open in one session simultaneously, so note the name.
4. Read the phase events to see how far the run has come.
5. Ask the agent to stop that run. A request to the agent is the way to stop one.

**What can mislead you.** The agent on the primary thread ending its turn doesn't mean the run is over. Runs execute in the background, and meanwhile that agent can work on something else, check on the run, or end its turn.

**After the run ends.** The session's agent ordinarily receives a turn to read what the run did, and from there it can reply to you or launch a further run. In some cases that turn arrives late or not at all, so don't build your cleanup around a guaranteed reply.

**Prevention.** Give the agent an instruction such as: "Before starting any workflow run, describe it to me and wait for my approval."